A consulting firm on Claude Enterprise has an old finance integration pointed at `/v1/organizations/usage_report/messages` and `/v1/organizations/cost_report`, authenticated with an Analytics API key. A new maintainer wants to know where it should point and what to tell finance.

Neither legacy endpoint is available to Claude Enterprise organizations. The integration belongs on the Usage and Cost Analytics API: `GET /v1/organizations/analytics/usage` for tokens and `GET /v1/organizations/analytics/cost` for spend. The API is in beta, so every request carries `anthropic-beta: analytics-usage-cost-2026-08-24`, and Enterprise organizations use a key with the `read:analytics` scope.

Finance should expect usage totals that may be higher than before. The legacy usage report skipped some Claude products, among them Cowork, text chats in Claude, and Claude Code in the terminal. The new API counts that usage, so a step up at the cutover can reflect wider coverage rather than more activity.